Ahead of annual raises, a finance partner wants to compare her company's salaries with outside pay figures. She asks which pay data providers the team's HR assistant names, and whether one is already wired in.

None is wired in. The HR plugin in Anthropic's knowledge-work-plugins repository has a compensation data category with no included server, and it lists three options: Pave, Radford and Levels.fyi.

In the plugin's files the category appears as `~~compensation data`, a placeholder for whatever tool the user connects there. Because the plugin describes workflows by category rather than by product, any MCP (Model Context Protocol) server for compensation data works. The plugin's `/comp-analysis` command analyzes compensation data, covering benchmarking, band placement and equity refresh modeling. Like all of the plugin's commands, it works standalone when she provides the context and details, so she can begin before choosing among the three.